**Compaction versus written memory**

Compaction and written memory both work around Claude's limited context window, but they solve different problems. Compaction replaces a conversation's history with a summary, which lets Claude continue a single conversation beyond the context limit. Written memory consists of notes Claude writes and later reads back, which keeps important details in context across multiple conversations.